`httpx2`, which is installed along with the Anthropic Python SDK, can make the token refresh call for Claude Platform Linked billing (beta). A direct HTTP request is needed because no Anthropic SDK covers `auth.claude.com`. Here `assertion` holds the app's client assertion JWT:

```python
import httpx2

response = httpx2.post(
    "https://auth.claude.com/v1/oauth/token",
    json={
        "grant_type": "refresh_token",
        "refresh_token": refresh_token,
        "client_id": "clid_01ABcDeFgHiJkLmNoPqRsTuV",
        "client_assertion_type": "urn:ietf:params:oauth:client-assertion-type:jwt-bearer",
        "client_assertion": assertion,
    },
    timeout=10,
)
```

Failure handling is absent from this code and has to be added with care. Certain retries after a failed refresh end the customer's connection, and certain failures mean pausing refreshes for every customer.